**Q: Those sandbox mask files that Claude Code flags are empty, so I can just delete them right now with my sessions open, right?**

Not yet. A mask file is a 0-byte read-only placeholder at a path the sandbox denies writes to, and one that a sandbox is still using is an active piece of its write protection. First quit each Claude Code session that can write where the files are. Check for:

- sessions in the project that holds the files
- sessions in a worktree of that project
- sessions that added the project as a working directory
- background sessions
- any session whose `/status` showed the warning

Then wait until every command those sessions left running has finished. Only at that point should you remove the listed files with `rm`.